**Two ways to have Claude reuse a prompt prefix**

A developer who wants the Messages API to reuse a prompt prefix can do so on any active Claude model. One route marks at least one content block directly:

```json
{
  "type": "text",
  "text": "Yes, please tell me about the Perseverance rover specifically.",
  "cache_control": {"type": "ephemeral"}
}
```

The easier route puts the same `"cache_control": {"type": "ephemeral"}` field once at the top level of the request body. Block-level marking is called explicit cache breakpoints and the top-level field is called automatic caching, and both turn on prompt caching.